# Design note: credentials and data in Claude Code Remote Control with Trusted Devices

Remote Control lets a browser or phone view and steer a Claude Code session that runs on a developer's machine. Trusted Devices is an optional control, off by default, that demands a verified device before anyone can view or steer those sessions from claude.ai, the Claude mobile apps, or Claude Desktop. It also covers Computer access in Cowork. Regular Claude chat, Claude Code in the terminal, and API usage fall outside its reach.

**Connection credentials.** A Remote Control connection relies on multiple short-lived credentials, each limited to a single purpose and expiring independently of the others. Messages travel through the Anthropic API over TLS, as they do in any Claude Code session.

**Machine credential.** Under Trusted Devices, the computer running Claude Code in the terminal gets a credential of its own. It arrives automatically when the developer signs in to the CLI.

**Device records.** For an enrolled browser, phone, or desktop app, the stored data is the device's public key plus basic metadata such as display name, platform, and enrollment time.

**Biometrics.** Biometric checks happen on the device, through the operating system or browser, by the same mechanism as passkey sign-in. Fingerprints, face data, and other biometric information are never received or stored by Anthropic.

**Transcript.** For as long as Remote Control is connected, Anthropic servers hold the session transcript: the user's messages, Claude's responses, and tool activity. This copy is what synchronizes connected devices and lets a session reconnect after the network drops. The Data usage policy governs its retention.

**Code execution and files.** Execution and filesystem access stay on the developer's machine throughout.